**The resuming stream, event by event**

A resuming request in Resumable Messages (Claude API, beta) streams the incomplete block again from its start. For text that paused at "An ind":

```sse
event: content_block_start
data: {"type": "content_block_start", "index": 0, "content_block": {"type": "text", "text": ""}}

event: content_block_delta
data: {"type": "content_block_delta", "index": 0, "replayed": true, "delta": {"type": "text_delta", "text": "An ind"}}

event: content_block_delta
data: {"type": "content_block_delta", "index": 0, "replayed": false, "delta": {"type": "text_delta", "text": "ex speeds up"}}
```

The block opens empty, the earlier text is repeated, and new text follows. Together the deltas read "An index speeds up".